**Q: One of my URLs is already showing up in Claude's answers. How do I get it blocked, and what will Anthropic want from me?**

Email Anthropic a request to block access to that URL, and include information proving that you own it. This route is meant for URLs that already appear in Claude outputs, and it applies to all content types. Any of the following can serve as proof of ownership:

- an ICANN registration
- a WHOIS lookup result
- a domain registration payment receipt
- an SSL certificate
- use of a domain-specific email address

The ownership information is a necessary part of the request, so gather it before you write.